`system` is a top-level parameter of `client.messages.create` in the Anthropic Python SDK, and it sets the system prompt for a Claude API request. It accepts a plain string, as shown below. A list of text blocks also works, for example `system=[{"type": "text", "text": STABLE_SYSTEM, "cache_control": {"type": "ephemeral"}}]`, where `STABLE_SYSTEM` holds the prompt text and `cache_control` marks it for prompt caching.

```python
response = client.messages.create(
    model="claude-opus-5-6",
    max_tokens=16000,
    system="You are a helpful coding assistant. Always provide examples in Python.",
    messages=[{"role": "user", "content": "How do I read a JSON file?"}]
)
```